Filtering an organization's Connectors (remote MCP servers) by their on/off switch can fail when the organization has more connector tool restrictions than the endpoint is able to filter by. In that case a `GET /v1/organizations/connectors` request that carries the `enabled` filter gets HTTP status 400, and repeating it changes nothing. The Claude API reports the condition with the code `too_many_connectors`. Only Claude Enterprise organizations can use this beta endpoint, which is closed to Claude Console organizations and to organizations with HIPAA readiness enabled.